The MCP Server Evaluation Guide in Anthropic's mcp-builder skill (anthropics/skills repository) asks the author of an evaluation to create 10 human-readable questions. Answering them must require only read-only, independent, non-destructive and idempotent operations, where idempotent means that repeating an operation has no further effect. Each question should be realistic, clear and concise, unambiguous, and complex, requiring potentially dozens of tool calls or steps. It should also be answerable with a single verifiable value that the author identifies in advance.